Model Context Protocol extensions have a space set aside for their own metadata on Agent Skills. An implementation that meets an unfamiliar key in that space is advised (SHOULD) to ignore it. SEP-2640, which reached Final status as the Skills Extension and was created 2026-04-23, put no keys there. The space consists of the keys in a skill's frontmatter `metadata` object that begin with `io.modelcontextprotocol/`.